**Q: TypeScript Agent SDK, untrusted repo as the working dir. Got a minimal snippet that doesn't load the repo's hooks?**

Set `cwd` to the directory and `settingSources` to `["user"]` in the `options` passed to `query`:

```typescript
import { query } from "@anthropic-ai/claude-agent-sdk";

for await (const message of query({
  prompt: "What files are here?",
  options: {
    cwd: "/path/to/untrusted-project",
    // Skip the directory's settings, hooks, and .mcp.json servers
    settingSources: ["user"],
  },
})) {
  console.log(message);
}
```

This session skips the directory's settings, hooks, and `.mcp.json` servers. User-level hooks and MCP servers of the account that runs the process still run in that directory. Claude can also still act there, read the files, and be influenced by what they say, so apply isolation technologies as well when the contents are untrusted.